Errors on all requests, with no exception stated, were the result that Anthropic announced on July 21, 2025 for a group of three models on the Claude Platform. The cause was retirement, which took effect that day. An application was affected if its requests named Claude Sonnet 3, Claude 2.1, or Claude 2.0.